**Putting reasoning next to the diff**

Reviewers who get only a written description of a pull request have to reconstruct the author's reasoning themselves. A page with notes placed alongside the changed lines removes that step, and it suits design changes as well as code diffs. In Claude Code you get one by requesting an artifact, an interactive page on claude.ai, with a prompt like "Make an artifact that walks through this PR. Render the diff with margin annotations and color-code findings by severity." The plans that include artifacts are Pro, Max, Ultra, Team, and Enterprise.